"Posture for this matter" is a step that the demand-intake skill, in Anthropic's claude-for-legal litigation-legal plugin, tells Claude to ask first, ahead of the core questions. It covers tone, response window, marking and signer. Claude is to record the answers in the intake under `## Posture`, placed before `## Parties`. They govern the remaining intake and the downstream draft, and any answer left blank is to be asked again rather than filled with a practice-level default.